A board member reading a vendor shortlist wants to hear why another firm, after testing several options, settled on one AI model over the rest.

JAKALA, a Milan-based data and AI company, gives three reasons for choosing Claude in Anthropic's case study. In JAKALA's evaluation, Claude reasoned well over the long, messy inputs typical of real client data. The team saw markedly more consistent behavior from it inside multi-step, tool-calling workflows. Its safety and steerability posture also matched the bar set by JAKALA's regulated clients. Marco Di Dio Roccazzella, Global Managing Director of JAKALA's Data and AI Business Line, said: "Claude refuses cleanly, asks for clarification rather than guessing, and is auditable in the way our regulated clients in banking, insurance, and telco genuinely require." At the time of the study, JAKALA's agents ran on Claude Opus 4.6, Claude Sonnet 4.6, and Claude Haiku 4.5.